Customers of a bakery pre-order service see the wrong pickup times, and nobody knows whether the website or the server is at fault. They are separate GitHub repositories. The developer considered merging them into a throwaway third repository so that an agent could read both.

No merge is needed, since one Claude Managed Agents session can mount several repositories. With the Go SDK, the slice gets one `OfGitHubRepository` element per repository:

```go
resources := []anthropic.BetaSessionNewParamsResourceUnion{
    {
        OfGitHubRepository: &anthropic.BetaManagedAgentsGitHubRepositoryResourceParams{
            URL:                "https://github.com/org/frontend",
            MountPath:          anthropic.String("/workspace/frontend"),
            AuthorizationToken: "ghp_your_github_token",
        },
    },
    {
        OfGitHubRepository: &anthropic.BetaManagedAgentsGitHubRepositoryResourceParams{
            URL:                "https://github.com/org/backend",
            MountPath:          anthropic.String("/workspace/backend"),
            AuthorizationToken: "ghp_your_github_token",
        },
    },
}
```

Each element has its own mount path and its own `AuthorizationToken` field. The slice is supplied as `Resources` in the params for `client.Beta.Sessions.New`.